**Three questions to ask about your setup**

Do you run your own tool loop? If your requests go through the SDK or the CLI, is it the latest version? Does your chosen model support the feature? Answer these before you start replying to slow custom tool calls right away and sending their results later. They are the prerequisites for async tools on the Claude API, and the version question matters only to SDK and CLI users.